To keep Write capabilities unavailable until a user has approved a community skill, fetching and analyzing it can be done in a read-only subagent. That is the defense-in-depth recommendation made by the installer in the Legal Builder Hub plugin from Anthropic's `claude-for-legal` repository. The approval itself must be a newly typed `yes` each time: the installer is built not to treat anything said earlier in the conversation as consent to write files to disk.